Before her game studio adopts any add-on for Claude, build engineer Amara writes a short inventory of what it contains. The studio's testers use the Qase Test Management Platform and have asked to connect it to Claude, so she needs the exact names of the tools involved.

The Claude marketplace listing for the Qase Test Management plugin, which it describes as a comprehensive integration with that platform, names 13 tools:

- `qase_api`
- `qase_case_upsert`
- `qase_ci_report`
- `qase_defect_upsert`
- `qase_discover_tools`
- `qase_get`
- `qase_project_context`
- `qase_regression_run`
- `qase_result_record`
- `qase_run_upsert`
- `qase_triage_defect`
- `qql_help`
- `qql_search`

Eleven of the names begin with `qase_`, and the remaining two, `qql_help` and `qql_search`, begin with `qql_`. Three end in `_upsert`: `qase_case_upsert`, `qase_defect_upsert` and `qase_run_upsert`. Amara copies all 13 into her inventory from the Tools list at claude.com/marketplace/plugins/qase-test-management.